A `deny` outcome on a custom tool call in Claude Managed Agents (beta) calls for no execution at all. Once the application reads `deny` in the call's `evaluated_permission` value, it skips the call and leaves the tool unrun. The agent is informed through a tool result stating that the call was denied. A `user.tool_confirmation` event cannot reverse the decision, because the API returns a 400 error for a confirmation sent on any event whose `evaluated_permission` is something other than `ask`.